**Q: Python project on `claude-code-sdk`. How do I switch to the Agent SDK?**

Uninstall the Claude Code SDK package, then install the Claude Agent SDK package:

```bash
pip uninstall -y claude-code-sdk
pip install claude-agent-sdk
```

Then check your dependency files. If `requirements.txt` or `pyproject.toml` lists `claude-code-sdk`, change that entry to `claude-agent-sdk`. The remaining work is in the code: imports move from `claude_code_sdk` to `claude_agent_sdk`, and you need to review the breaking changes in v0.1.0. For Python, those include the rename of `ClaudeCodeOptions` to `ClaudeAgentOptions` and the fact that Claude Code's system prompt is no longer the default.